Reassigning `messages[0]` after a Claude API conversation has begun, whether to refresh environment details, update instructions or move text elsewhere, invalidates the `thinking` blocks that follow it under the preserved-thinking prefix check. State the context a single time and leave it untouched. Describe what changed in a newly appended message, with one exception: files or stored memories the user wouldn't expect Claude to trust belong solely in `tool_result` blocks. The break carries kind `blocks_modified` or `blocks_removed` and the pattern `first_message_rewritten`.